# Decision guide: auto mode and approvals under `settings-hipaa.json`

This guide covers the choices that the HIPAA settings example README in the anthropics/claude-code repository lays out for administrators deploying `settings-hipaa.json` as Claude Code's `managed-settings.json`.

**Starting point.** With the HIPAA configuration applied, sessions begin in Manual mode. Auto mode is not removed, so developers can still use it unless you turn it off.

**Will developers use auto mode?** In auto mode, a classifier takes a person's place in reviewing each action. If an injected instruction gets past the classifier, it runs with nobody approving it.

- If yes, keep the `sandbox` block in the file.
- If you want auto mode gone, set `disableAutoMode` to `"disable"`.

**Did you set `disableAutoMode` to `"disable"`?** Then leave `strictPluginOnlyCustomization` in place too. User and project subagent files can declare their own permission mode, and this key stops those files from loading.

**Does your policy require a person to approve each command?** The key `sandbox.autoAllowBashIfSandboxed` defaults to `true`. At that value, Bash commands that run inside the sandbox go ahead without a prompt, apart from the exceptions documented for auto-allow mode, so the sandbox is the control for those commands.

- If the sandbox is an acceptable control for them, leave the default.
- If a person must approve each one, set `sandbox.autoAllowBashIfSandboxed` to `false`.

The README calls the file a sample, and it leaves your organization responsible for confirming that the final configuration meets its needs.